Withdrawing approval for a remote machine doesn't guarantee that Claude Code sessions on it stop. Starting with v3.6556.0, Claude Desktop attempts to end the user's SSH sessions there, but the attempt depends on Desktop being connected to the machine at the moment it reads the updated host list. Picking up the change can take Desktop half an hour or longer. Sessions that survive are stopped by ending the processes remaining on the machine. The host list in question is the managed settings key `sshHostAllowlist`.